An archiving job written by Mei, a backend developer at a publishing house, downloads files from Claude chats and checks each against a hash it looked up earlier. One file fails the check on every retry, and she suspects corruption.

Two hashes are involved in the Claude Compliance API. The `md5` field from Get file metadata (`GET /v1/compliance/apps/chats/files/{claude_file_id}`) is a lowercase hex MD5 recorded at upload time. The sibling `/content` endpoint, which downloads the bytes, sets a `Content-MD5` header computed over the exact bytes it serves, encoded in base64 per RFC 1864. When the two disagree, the `Content-MD5` header is authoritative.

Mei changes the job to verify downloads against the header. Since the header is base64 and the field is hex, she also converts them to one encoding before comparing them.